**Q: Unenforceability defenses in ip-legal infringement-triage: which ones, and who decides?**

There are three, and an attorney decides each. In the utility patent workflow of the `infringement-triage` skill, from Anthropic's claude-for-legal repository, Claude raises an inequitable conduct flag, a prosecution laches flag, and an assignor / licensee estoppel flag. The skill says of them, "Each is attorney-only." These unenforceability defenses are listed separately from the invalidity defenses, such as anticipation (§ 102) and obviousness (§ 103), which Claude also flags without opining. Both sets appear among the defense flags in the patent mode output, which includes routing to patent counsel.